`setPlatformSettings` writes platform settings in the TRES MCP GraphQL API. It uses patch semantics: only the included fields are merged, and existing values are preserved. The `platform` argument, naming the target blockchain or exchange, is required. `internalAccountId` is optional and limits the change to one wallet; omitting it makes the change platform-wide. `introspect("setPlatformSettings")` lists all available arguments.

```graphql
mutation {
  setPlatformSettings(
    platform: ARBITRUM
    internalAccountId: 714128    # omit for platform-wide
    commitStrategy: FULL
    minLastSyncedAt: "2025-01-01T00:00:00+00:00"
  ) {
    settingsId
    platformSettings {
      commitStrategy
      minLastSyncedAt
    }
  }
}
```